Retrieving, listing or archiving Agents, Sessions and Vaults in Claude Managed Agents (beta) can run at up to 600 requests per minute for an organization. Making new ones gets half that allowance, 300 requests per minute. A service that sent 400 session-creation calls within a minute would exceed its limit, while 400 session retrievals on their own would fit. The lower figure belongs to the endpoint group called create operations, and the higher one to the group for all other operations.